**Where per-member settings go in Claude's browser toolset**

Two things can be set member by member in the Claude API's browser use tool: whether the member tool is offered to Claude (`enabled`) and whether the toolset's definition is deferred for tool search (`defer_loading`). You write those fields inside an object named after the member, for instance `"hold_key": {"enabled": false}`. All such objects sit together under `configs`. That field is one of three that the `browser_toolset_20260801` entry takes beyond its `type`; the remaining two are `cache_control` and `allowed_callers`.